Two engineers at a solar-installation company talk past each other for ten minutes. One builds a quoting chat on `POST /v1/messages` and wants the server to remember it between turns. The other works with Managed Agents and suggests using the thread endpoints she knows from there.

They mean different Claude Platform features that share a word. A session thread lives inside a Managed Agents session and has its own endpoints. A message thread is a beta feature that exists only on the Messages API: the server keeps a conversation for a short time so that later requests send only new messages. No API lists, reads or deletes a message thread.

The quoting chat needs the message thread. It adds `"thread": {"type": "create"}` to its first request and sends the beta header `message-threads-2026-08-12` on every request.